**Briefing: three HubSpot field traps noted in the lead-triage reference**

The file hubspot-scoring.md belongs to the lead-triage skill of Anthropic's small-business plugin (repository anthropics/knowledge-work-plugins). Besides listing field names, scoring weights and default ideal customer profile (ICP) settings, it warns about places where HubSpot data is not where one would look for it.

**The last-activity date has an unexpected name.** The contact field that HubSpot displays as "Last Activity Date" is `notes_last_updated`, and the skill's recency penalty is based on it. The reference states that the contact object has no field called `hs_last_activity_date` and tells Claude not to look for one.

**Company details sit on the company record.** According to the reference, `industry` and `numemployees` do exist on contacts but are almost never filled in, and the contact's `company` field is usually empty. Claude therefore fetches each lead's associated company and reads `name` for display, `industry` for fit, `numberofemployees` for exact headcount, and `hs_employee_range` when the exact headcount is blank. The contact-level `industry` and `numemployees` are a last resort, used only when a lead has no associated company at all.

**Note text does not come with the contact.** The urgency score awards +15 when a note contains an urgency keyword such as "urgent" or "ASAP". The reference explains that HubSpot treats note bodies as engagements, so they never arrive in a contact property pull. The `num_notes` field shows only that a note exists. To fire the keyword signal, Claude has to follow the contact → notes association and read `hs_note_body`.